A user who is already logged in to a product and wants to add Claude as another way to log in should begin from a form rather than a link. An app that will need a fresh ID token later asks for a refresh token. A back end that wants the authorization URL's values kept out of the browser makes one extra request, called a pushed authorization request. Each of these needs modifies Step 1, the authorization step, of Sign in with Claude, a Beta Service on Claude Platform.